**Q: I'm the admin and already have a Linear account. Can I just generate a key from my own profile for Claude Tag?**

Use a separate account instead. The Claude Tag Linear connector takes a Linear personal API key, and that key should come from a dedicated Linear seat set up for Claude, not from your own account. The reason is traceability: with its own seat, Claude's activity appears under that seat in Linear's audit log. While creating the key, scope it to the specific Linear teams Claude should work in. Linear's guide to personal API keys is at https://linear.app/developers/graphql#personal-api-keys.